How many requests must share a prefix before Claude prompt caching pays for itself? Take a model with cache reads at about 0.1× base input. Two requests suffice for a 5-minute entry, costing 1.25× + 0.1× = 1.35× instead of 2×. A 1-hour entry needs at least three, costing 2× + 0.2× = 2.2× instead of 3×. These counts are the break-even points for each TTL (time to live). They shift proportionally on models with cheaper reads, such as Claude Fable 5.2 at 0.025×.